Even "thanks, never mind" gets refused once a user has tripped the filter, and the developer of a ferry operator's prompt checker wonders whether his code caches the first refusal.

There's no cache bug. With Inference hooks, the Claude Enterprise feature that asks an organization's AI security server for an allow or deny verdict before inference, each request includes the whole conversation. The denied message is sent again with every later one. A server that evaluates the whole transcript finds the same content each time and denies those requests too.

The way out is on the user's side: remove the denied content from what the app sends next, including any file that Claude would read again. The steps differ by app. In claude.ai, for example, the user edits the denied message or starts a new chat. The developer adds that advice to his `deny_reason` text.